# Design note: automatic defaults for previews in Claude Desktop, and their overrides

The preview feature in the Code tab of Claude Desktop does two things without being asked, and one file, `.claude/launch.json`, can override both.

**Default one: server detection.** Claude works out how the project's dev server starts and records it in `.claude/launch.json`, at the root of whichever folder was chosen when the session began. That folder is the preview's working directory, which sets the limit of detection. When a parent folder was chosen, dev servers in its subfolders are not picked up. The remedies are a session started in the subfolder or a manually written configuration.

To override the detected setup, for instance to run `yarn dev` in place of `npm run dev` or to use a different port, edit the file. Comments are allowed in its JSON. A basic version:

```json
{
  "version": "0.0.1",
  "configurations": [
    {
      "name": "my-app",
      "runtimeExecutable": "npm",
      "runtimeArgs": ["run", "dev"],
      "port": 3000
    }
  ]
}
```

**Default two: auto-verify.** The `autoVerify` setting starts out enabled. Once Claude has edited files, it captures screenshots, looks for errors, and confirms that the changes work before it finishes its response.

To disable it for a project, put `"autoVerify": false` at the top level of the file, beside `version`. The Browser pane's **⋯** menu has an **Auto-verify changes** control for the same purpose; open **More settings** in that menu if it isn't visible. Disabling it stops only the automatic check. The preview tools stay in place, and you can ask Claude for a verification whenever you want one.